Nothing personal should end up in a practice configuration unless the user types it or approves it. To that end, the home-directory file `~/CLAUDE.md`, personal notes, other conversations, personal Claude history and ambient context are all off limits during setup, leaving typed answers and explicitly uploaded documents as the only inputs. A detail that already appears in the current conversation, like a firm or company name, needs the user's confirmation before Claude uses it. These instructions to Claude come from the cold-start-interview skill of the employment-legal plugin in anthropics/claude-for-legal.